`Pinecone` and `ServerlessSpec` are the two classes imported from the `pinecone` Python package in the February 2024 Claude Cookbook notebook "Retrieval-augmented generation using Pinecone". `Pinecone` creates the client from an API key. `ServerlessSpec` describes the index specification, meaning the cloud provider and region where the index will be deployed. The notebook picks AWS and `us-west-2`:

```python
from pinecone import Pinecone
pc = Pinecone(api_key=PINECONE_API_KEY)

from pinecone import ServerlessSpec
spec = ServerlessSpec(cloud="aws", region="us-west-2")
```